Workflows written for a v0.x release of Anthropic's Claude Code action for GitHub can be updated by following step-by-step instructions in a Migration Guide. The target is v1.0, a version that the project's README says makes configuration simpler and stays compatible with most existing setups. The guide is part of the documentation for Claude Code Action (anthropics/claude-code-action).